**Why does dependency pinning matter for a mere eval script?**

*It's test tooling rather than production code, so I've never bothered with a lockfile.*

It matters because of what you approve in the `/claude-api hillclimb` loop. You allow the eval runner command for the session, and that allowlist entry is the loop's security boundary: everything the command executes runs under your standing approval, including during rounds you aren't watching. The runner's dependencies are part of what it executes, so keep a lockfile and install from it:

```bash
npm ci
```

The scaffold's harness-integrity gate, a hash check on harness files, includes the lockfile but not `node_modules/`, and it only detects changes.